New hires on Lucía's team keep starting Claude in the payments folder without knowing that its owners maintain an add-on with that area's conventions. She has been sending reminder messages by hand.

A `SessionStart` hook in Claude Code can deliver the reminder. Whatever plain text the hook prints to stdout is added to Claude's context before the first prompt. Once conventions live in plugins (versioned bundles of skills, hooks, and commands), nothing else signals which plugin belongs to an unfamiliar part of the tree.

Lucía commits a path-to-plugin map to the repository and writes a script that does three things: it reads the launch directory from the hook input, looks that directory up in the map, and prints the recommendation. After she registers the script as a `SessionStart` hook, Claude has the recommendation in context and can relay it in its first reply.